Amara teaches a systems programming course and wants existing projects her students can read before they build Zoom apps on Linux. Some will record sessions, and others will build windowed interfaces in different toolkits.

The video-sdk/linux skill of the Zoom plugin, a partner-built plugin in Anthropic's knowledge-work-plugins repository, points to three sample repositories on GitHub for the Zoom Video SDK for Linux:

- `zoom/videosdk-linux-raw-recording-sample` covers raw audio and video capture.
- `tanchunsiong/videosdk-linux-qt-quickstart` covers Qt6 UI integration.
- `tanchunsiong/videosdk-linux-gtk-quickstart` covers GTK3 UI integration.

The recording group starts with the first, at https://github.com/zoom/videosdk-linux-raw-recording-sample. Students building a Qt interface use the second, and those who chose GTK use the third. The raw recording sample sits under the `zoom` account, while both quickstarts are under `tanchunsiong`.